**`StreamableHTTPServerTransport` with `sessionIdGenerator: undefined`**

`StreamableHTTPServerTransport` is the MCP TypeScript SDK class that Anthropic's JavaScript MCP server quickstart uses for Streamable HTTP, where each POST to `/mcp` is one MCP request. Setting `sessionIdGenerator` to `undefined` means no sessions, which makes the server stateless. This is the simplest shape for a server and is enough for tools like the quickstart's dice-rolling `roll_dice`.

```js
import { StreamableHTTPServerTransport } from '@modelcontextprotocol/sdk/server/streamableHttp.js';

const transport = new StreamableHTTPServerTransport({ sessionIdGenerator: undefined });
```